The JWT (JSON Web Token) is the credential required to join a Zoom Video SDK session, according to the Session Join Pattern guide in the partner-built Zoom plugin. The guide labels the point **CRITICAL** and states: "You need a JWT token to join sessions. Generate from your SDK credentials." Those credentials are the developer's SDK key and SDK secret, which the guide's Python and Node.js examples hold in `SDK_KEY` and `SDK_SECRET`.